**Messages API: where can `search_result` go?**

*Tool output only, or elsewhere too?*

There are two valid locations in a Claude Messages API request. A `search_result` block can sit inside a tool result, which suits a custom search tool that fetches content on demand. It can also go straight into a user message, which suits content you fetched or cached beforehand. The block looks the same in both places:

```json
{
  "type": "search_result",
  "source": "https://example.com/returns",
  "title": "Returns Policy",
  "content": [{ "type": "text", "text": "Items can be returned within 30 days." }],
  "citations": { "enabled": true }
}
```

Assistant messages that contain search results are rejected. Inside a `tool_result`, once one block is a `search_result`, every block in that content array has to be one; a mix triggers a validation error.